**Five of my jobs will start at once, all pointing at the same Claude Managed Agents environment. Will they overwrite each other's files?**

No. An environment in Claude Managed Agents (beta) is a sandbox configuration, not a running machine that sessions log into together. It describes the sandbox where your agent runs, and you create it a single time. Whenever you start a session, you hand over that environment's ID. All five sessions can reference the same ID, yet every one of them receives a separate, isolated sandbox in the form of a fresh Linux container. What they have in common is the configuration; the containers themselves are distinct, so you have no reason to create five environments just to keep the jobs apart.